The default lifetime of content stored by Claude API prompt caching is 5 minutes. That timer is not fixed from the first write: every time a request reuses the cached content, the timer is refreshed, and the refresh carries no extra cost. A cached document that keeps being reused at intervals shorter than 5 minutes therefore stays available. An optional 1-hour lifetime also exists, at a higher cache-write price.